**Port IO plugin for Claude: full tool list?**

The Claude marketplace listing for Port IO names 12 tools:

```
list_blueprints
list_entities
list_scorecards
list_actions
run_action
search_port_knowledge_sources
load_skill
upsert_blueprint
upsert_entity
upsert_scorecard
upsert_action
list_integrations
```

Five of them start with list_, covering blueprints, entities, scorecards, actions and integrations. Four start with upsert_, for blueprints, entities, scorecards and actions. The remaining three are run_action, search_port_knowledge_sources and load_skill. The plugin as a whole connects Port's context lake and software catalog to Claude.